**Silencing spans from a background job**

*A nightly batch job in our Java service makes lots of Claude API calls, and its spans clutter the dashboards. Do I have to tear out OpenTelemetry for the whole process to stop them?*

You can leave the process-wide setup alone. The Anthropic Java SDK lets you switch tracing off for an individual client: the builder's `.openTelemetry(...)` method accepts `false`. Give the nightly job a client of its own built that way:

```java
var quietClient = AnthropicOkHttpClient.builder().fromEnv().openTelemetry(false).build();
```

Route the job's calls through `quietClient`. The switch belongs to that one client, so the rest of the service can go on using a separate one, such as `AnthropicOkHttpClient.fromEnv()`, for the calls you do want traced.